A developer at a tutoring company is adding a model picker to an internal tool. Staff need friendly labels, and he wants his logs to record the exact model behind a short name like `haiku`. So far he has maintained that mapping in a spreadsheet.

The TypeScript Claude Agent SDK's `ModelInfo` type describes an available model and supplies these pieces:

- `value`: the model identifier to pass in API calls.
- `displayName`: a human-readable name.
- `description`: a description of the model's capabilities.
- `resolvedModel`: the model ID that `value` resolves to, such as `claude-haiku-5-5` for the `haiku` alias entry.

```typescript
function toOption(m: ModelInfo) {
  return {
    id: m.value,
    label: m.displayName,
    hint: m.description,
    logAs: m.resolvedModel ?? m.value,
  };
}
```

`resolvedModel` is optional and requires Claude Code v2.1.197 or later, so the code falls back to `value` when it is `undefined`.